An administrator set approval rules for a plugin in the organization's plugin settings, but the plugin's server ignores them. She finds that the company also pushes a server with the same address.

In Claude Desktop on 3P (third-party), the policy of a `managedMcpServers` entry, the key for organization-pushed MCP servers, also covers a plugin's server that has the entry's URL or name. That plugin server follows the entry, not `orgPluginSettings`, even when the entry has no `toolPolicy` at all.

Two kinds of entry match more narrowly. A built-in entry, one that sets `server`, applies to the plugin's server only when it has a `toolPolicy`. A local entry applies only where it has a `command`.

She should put the rules in the matching entry's `toolPolicy`. For plugin servers that Claude Code runs, `allow` counts only in a `policy-only` entry or `orgPluginSettings`.